A podcast producer making a vertical trailer has an approved first clip and its audio file. He expects that the remaining clips will need a cloned voice and a separate lip-matching pass, done one at a time.

QuickDesign's UGC video pipeline (quickdesign plugin in anthropics/claude-plugins-community) uses neither. Segments 2..N are generated in parallel with Seedance 2.0 R2V (reference-to-video):

```bash
quickdesign video generate \
  --provider seedance \
  --reference-image <segN-ref.png> \
  --reference-audio <seg1-audio.mp3> \
  --aspect-ratio 9:16 --duration <Ns> --resolution 1080p \
  --wait -o <segN.mp4> \
  -p '<@Image1 + action + dialogue + no-music + no-subs + 9:16>'
```

`--reference-audio` points to the audio extracted from Segment 1 and is mandatory. `--reference-image` is the edited image in angle-cut style, where the angle changes between segments, or the same original in single-reference style. Each call is one Seedance API hit with no TTS, voice clone or lipsync overlay, because voice matching happens natively inside Seedance.